Some agreements do not reveal their renewal date in metadata, and a person has to read those contracts. They get flagged during the bulk load that fills the renewal register from the contract management system and DocuSign. That load is meant to happen once; afterwards, renewals enter the register when contracts are reviewed. Both rules govern Mode 3 of renewal-tracker, a skill shipped in the commercial-legal plugin of Anthropic's claude-for-legal GitHub repository.